**`N tools left out` in the Claude Code `/mcp` view**

`N tools left out` is a label that Claude Code shows beside an MCP server in `/mcp`. It means that some of the tools from that server were withheld from Claude because the Anthropic API would reject their input schemas, the definitions of the input each tool accepts. `N` is the number of tools affected. The same situation can also be reported as `Claude wasn't given N tools because the Anthropic API would reject their input schemas`. In both cases, the cause is tools with invalid input schemas.